A Python job that reports finished investigations to Anthropic needs three things: a client built with the key stored in `ANTHROPIC_ADMIN_KEY`, the Safety Case's ID, and the team's finding. Check the finding before running the job, since submitting it closes the case permanently against a different answer.

```python
import os
import anthropic

client = anthropic.Anthropic(api_key=os.environ["ANTHROPIC_ADMIN_KEY"])

case_id = "rvc_01Hq3Zt8KpWv5NcR2yLbXs7D"
case = client.beta.compliance.review.cases.respond(
    case_id,
    determination="violation",
    policy_categories=["cyber"],
)
print(case.status.type)
```

The last line prints the status of the Safety Case that comes back. The method doing the work is `client.beta.compliance.review.cases.respond`, the Python SDK's respond call for the beta Safety Cases API.